**Q: A friend at another company and I both call the Claude API, but our limits seem to differ. Aren't they the same for everybody?**

Not necessarily, because Claude API limits are grouped into usage tiers. A usage tier is a level that an organization sits on, and each level comes with its own pair of caps. One is the spend limit, the most your API usage may cost in a month. The other is the set of rate limits, measured in requests per minute (RPM) and tokens per minute (TPM). If your two organizations are on different tiers, each is subject to the spend and rate limits of its own tier.